`allowed_hosts` is a setting of `TransportSecuritySettings` in the MCP Python SDK. It lists the MCP server's public hostname, and the SDK refuses requests sent to any other name.

```python
security = TransportSecuritySettings(
    allowed_hosts=["rooms.example.com", "rooms.example.com:*"],
)
```

The ending `:*` matches any port number. The SDK's deployment guide says to list the public hostname both with and without that ending. This setting doesn't replace sign-in, which still decides who can call the tools.